**SDK support for the Claude Code routine fire endpoint**

The routine fire endpoint, an experimental API that starts a run of a saved routine on Claude Code on the web, is not in the SDK. Its token model, a per-routine bearer token, differs from Claude Platform authentication. Typical callers, such as CI jobs and alerting webhooks, send the request directly:

```bash
curl -X POST https://api.anthropic.com/v1/claude_code/routines/$ROUTINE_ID/fire \
  -H "Authorization: Bearer $ROUTINE_TOKEN" \
  -H "anthropic-version: 2026-10-21" \
  -H "Content-Type: application/json" \
  -d '{"text": "Sentry alert SEN-4521 fired in prod. Stack trace attached."}'
```